An FP&A analyst splits his day between drafting memos and fixing spreadsheets, and he is unsure whether one AI tool should cover both. Alice Fong, on Anthropic's corporate finance and strategy team, uses two in parallel, as she describes in her May 2026 article. Claude Cowork handles writing and synthesizing information in a document or deck. Claude for Excel lets her edit with Claude directly in the financial model. In practice, her board deck and monthly financial review go through Claude Cowork, while work on the model itself, such as tracing references across tabs and diagnosing problems, happens in Claude for Excel. The analyst could divide his own memos and spreadsheets along the same line.